**Worked example: a Tunnels API key leaks in Claude Enterprise**

An engineer discovers a Tunnels API key in a place where other people can read it. The organization runs two research preview MCP tunnels, which carry requests to its MCP servers. Tunnel A's page in claude.ai shows a **Beta token**. Tunnel B's page carries the banner "This is a beta tunnel". The team starts from tunnel A and follows the leak response for pages that show a Beta token or say "Use connect tokens for this tunnel".

1. **Revoke the keys.** An Owner opens the **Tunnels** page, selects **Manage keys** under **Tunnels API**, and revokes every active key, including those that weren't found in the open.
2. **Ask whether more than a key is involved.** If a cluster, a host, or an Owner's account could also be exposed, the response for a compromised MCP tunnel comes next, and it already contains the check of each tunnel. Here the team has no such suspicion and moves to the key case.
3. **Treat Beta tokens as exposed.** The Owner rotates tunnel A's Beta token and contacts the Anthropic account team. Tunnel clients that use that token disconnect at the rotation.
4. **Handle tunnel B by the beta tunnel steps.** After key revocation, the Owner removes each custom connector that points at the tunnel domain, archives the tunnel, and the team notifies Anthropic. Archiving can't be undone.
5. **Check each tunnel.** This step closes the key case.

The order matters: keys are revoked first, then the cluster, host, or account case is followed if it applies, then the key case.